A Eulerian Technologies user who wants to study a full customer journey, test incrementality, or look at marketing mix modeling (MMM) and its saturation curves can bring those questions to Claude. Multi-touch attribution models and view-augmented attribution are accessible in the same way, and Claude can handle the management of media categories and real-time attribution model configurations. This set of attribution features belongs to the Eulerian Marketing Platform MCP, as described on its Claude marketplace page.